**Two caveats a trade study may carry**

A report from `trade-study-report`, a skill in the claude-for-manufacturing plugin, may say that part of the requested design space went unexplored. That statement is owed whenever the engineer asked to vary a parameter that does not drive the model, which shows up as a non-empty list such as `requested_not_driving: ["hole_pattern"]`. A report may also note that the engineer did not confirm the set of variants, which follows from the boolean `variant_count_confirmed` being false. The plugin's variant manifest contract requires both caveats.